**Looking at threats, events and audit logs through Claude**

For threat alerts in a Reco tenant, Claude has two tools available: `list_threat_alerts` and `get_threat_alert`. Events are covered by `list_events` and audit logs by `list_audit_logs`, while threat detection policies and exclusions correspond to `list_threat_detection_policies` and `list_exclusions`. These six threat and event tools belong to the Reco connector, the Claude marketplace listing for Reco's MCP (Model Context Protocol) server.